Some custom tool calls in a Claude Managed Agents session get no action and no reply from the client. A handler written with the Anthropic Java SDK (beta API) might assume that every `agent.custom_tool_use` event deserves a result, but one case is excluded: the call whose `evaluated_permission` is `deny`. The handler skips the tool's code and sends nothing back for that call. Reading the permission is therefore the first step in handling the event. An `ask` value takes a separate path, with confirmation ahead of execution.